BrowserStack's Claude plugin supports testing with natural language, according to its marketplace listing. From plain English prompts, a user can create test cases and test runs, launch sessions on real browsers and devices, run accessibility and visual checks, pull failure logs, and get AI root cause analysis, meaning an AI-produced account of what caused a failure.